# Design Note: An Invoice Must Have at Least One Line (PHP SDK)

**Context.** An accounting tool uses structured outputs on the Claude API, a stable feature in which the response conforms to a JSON schema, to turn invoice text into objects. The Claude PHP SDK derives the schema from classes. An invoice with no line items is useless to the tool, so the list must never be empty.

**Class requirements.** Both the invoice and the line are model classes. A model class implements the `StructuredOutputModel` interface from `Anthropic\Lib\Contracts` and uses `StructuredOutputModelTrait` from `Anthropic\Lib\Concerns`.

```php
use Anthropic\Lib\Attributes\Constrained;
use Anthropic\Lib\Concerns\StructuredOutputModelTrait;
use Anthropic\Lib\Contracts\StructuredOutputModel;

class InvoiceLine implements StructuredOutputModel
{
    use StructuredOutputModelTrait;

    #[Constrained(description: 'What was billed')]
    public string $label;

    public float $amount;
}

class Invoice implements StructuredOutputModel
{
    use StructuredOutputModelTrait;

    public string $vendor;

    #[Constrained(itemClass: InvoiceLine::class, minItems: 1)]
    public array $lines;
}
```

**Decision.** The rule lives in a `#[Constrained]` attribute on `$lines`, written with named arguments. `itemClass` names the nested model that each element follows, and `minItems: 1` rules out an empty list. The SDK sends both in the schema, so the API enforces both.

**Why `itemClass` is needed.** PHP's `array` type says nothing about its elements. The SDK adds an `items` schema only when the element type is a nested `StructuredOutputModel`, declared through `itemClass` or a `/** @var InvoiceLine[] */` docblock.

**Known limit.** `minItems` accepts 0 or 1 and nothing higher, so it cannot express "at least two lines."

**Other API-enforced options.** Besides `itemClass` and `minItems`, the arguments sent in the schema are `description`, `format` and `const`. This design uses `description` on `$label`.